Look at your MCP tunnel's page in claude.ai before you start troubleshooting. A **Beta** badge, a **Beta token**, or the absence of a **Connect tokens** section each mark it as a research preview tunnel. In that case the release number decides your path. With 3.0.0 or anything later, the Claude Enterprise tunnel check instructions apply. With anything earlier they don't, and your options are upgrading from research preview or getting in touch with your Anthropic account team.